**Why a planned seat change can disappear on a Claude Team plan**

An Owner who arranges a seat change for the next renewal and later adds seats will find that the earlier arrangement has been replaced. The same happens when a new invite is accepted or when another change is submitted. The reason is that a Claude Team plan keeps just one pending scheduled seat change at any time.